Running Claude's Python orchestration mode example without arguments still gives the agent a job: explore the current directory, then review thoroughly what it does, its code-quality issues, and concrete improvements. Orchestration mode is the session-level switch that makes subagent fan-out the default. To replace that job with your own, pass it as the first command-line argument, which the entry point reads from `sys.argv[1]`.

```bash
python orchestration_mode.py "Review this repository for flaky tests and propose fixes."
```